**How an `Input` looks with and without focus in a Claude Code mod**

An `Input`, the text field element of a Claude Code mod, changes its appearance with the keyboard focus. Unfocused, it shows its label and its placeholder. Focused, its label turns bold, a cursor appears, and the `submitLabel` text shows after `⏎`. Once the user types, the typed text replaces the placeholder.

```javascript
Input({
  key: 'title',
  label: 'Title',
  placeholder: 'Type a title and press Enter',
  value: '',
  submitLabel: 'save',
  onSubmit: () => {},
})
```

With the focus, this field shows a bold "Title" and the word "save" after the return sign.